**Should aggregate scores be saved per variant?**

No file needs to store them. When hill-climbing a Claude-powered app against a fixed eval (`/claude-api hillclimb`), the report recalculates aggregates from each variant's `results.jsonl`. What a variant can carry is a short optional header: a description, a note on anything suspicious, and a target chosen from `system_prompt`, `skill`, `tools` and `code`.

```json
{"description": "Enable web_search tool", "target": "system_prompt", "suspicious": "val lift not replicated on a second seed"}
```

That header is the variant's `summary.json`.